The author of a crossword-construction tool wants the agent that fills grids to have restricted network access. His first guess is that changing the hosting choice does this, so he keeps staring at `config.type`.

These are two independent settings in a Claude Managed Agents (beta) environment, the resource that describes where an agent runs. `config.type` answers the hosting question with `cloud` or `self_hosted`. Network access has its own object, `config.networking`, whose `type` is `unrestricted` or `limited`. He can leave hosting on `cloud` and set the network separately:

```json
{
  "name": "grid-filler",
  "config": {
    "type": "cloud",
    "networking": { "type": "limited" }
  }
}
```

`networking` is a union type, so the SDK's type definitions are the place to check the full shape of each variant. He sends the body through `client.beta.environments.create` in TypeScript or Python, or `client.Beta.Environments.New` in Go.